Will Claude lose all of its reasoning from here on? The builder of a crossword construction assistant on `claude-sonnet-5-5` asks this before enabling `thinking.block_binding.prefix_mismatch_behavior: "drop_block"`, which needs the beta header `anthropic-beta: thinking-binding-controls-2026-08-01`.

Only invalid thinking goes. Suppose a single code change altered content ahead of thinking blocks 1 and 2, so both fail the Claude API's prefix check:

- Request 1, without the setting, gets a 400 error.
- Request 2, with `"drop_block"`, drops blocks 1 and 2, and Claude produces block 3.
- Request 3 drops 1 and 2 again, keeps 3, and adds 4.
- Request 4 drops 1 and 2, keeps 3 and 4, and adds 5.

The `input_transformations` array lists each block the API dropped, so the developer can verify what was lost. If the code changes something on every turn instead of once, each turn loses the earlier turns' thinking.